**A quick check from the terminal**

It is late, and Hannah, the on-call engineer at a travel booking site, has been asked whether the company's agent jobs are configured as expected. She has a shell and an API key in `ANTHROPIC_API_KEY`, and she doesn't want to set up a project just to look.

One curl command against the Claude API is enough. Managed Agents deployments, a beta feature, are listed with a GET request to `/v1/deployments`:

```bash
curl https://api.anthropic.com/v1/deployments \
    -H 'anthropic-version: 2026-10-21' \
    -H 'anthropic-beta: managed-agents-2026-04-01' \
    -H "Authorization: Bearer $ANTHROPIC_API_KEY"
```

The key travels as a bearer token in the `Authorization` header, and the other two headers name the API version and the beta. With no query parameters, Hannah gets up to 20 active and paused deployments on the first page, with archived ones excluded.